Launching parallel subagents (agents given delegated parts of a job) is only the start; they must be sustained, and messages must keep flowing with those that run a long time and with peer agents. Claude Fable 5 manages that continuing communication reliably. At dispatching and sustaining parallel subagents, it is significantly more dependable than Claude Opus 4.8. These gains make up its improvement in delegation and collaboration.